Zapier is a plugin listed in the Claude marketplace, on the page claude.com/marketplace/plugins/zapier. The listing presents it as a way to connect apps to an AI workflow. It names three things a user can do with Zapier actions: discover them, enable them, and execute them. All three steps take place directly from the user's client, according to the listing's own wording.